**`modelDiscoveryEnabled` and gateways without `/v1/models`**

`modelDiscoveryEnabled` is a Claude Desktop on third-party (3P) configuration key that affects whether the app calls an LLM gateway's `/v1/models` endpoint. When every entry in the `inferenceModels` list has the full model ID that the gateway accepts, the app skips that call, but setting `modelDiscoveryEnabled` to `true` is the exception that stops the skip. Full IDs in every entry are the setup to use for a gateway that doesn't implement `GET /v1/models`, which is an optional endpoint.